One Claude API error concerns where thinking blocks, the content blocks with Claude's reasoning, are placed in a conversation:

```text
messages.{i}.content: thinking blocks may only be in `assistant` messages
```

The message means that a thinking block has ended up in a `user` message. Find that block and move it back to the assistant message that it came from.